**Why advisor results survive a tool removal and thinking blocks do not**

Two kinds of block accumulate in a Claude API conversation that uses the advisor tool, a beta feature (`advisor-tool-2026-03-01`) through which the requested model consults a second model. One kind is the `advisor_tool_result` block, which holds the outcome of a consultation. The other is the thinking block. Both reach later requests because the application must append the complete `response.content` to `messages` after each turn, advisor blocks and all. They react differently when `tools` changes.

Advisor result blocks are tolerant. If a later request leaves the advisor out of `tools`, they cause no error so long as the `advisor-tool-2026-03-01` beta header is still present, and the model cannot consult the advisor on that turn. A separate rule applies while an advisor call is pending: omitting the tool then returns a 400.

Thinking blocks are less forgiving. Taking the advisor away, giving it another `model`, or altering its `caching` each counts as an edit to `tools`, and such an edit invalidates the thinking blocks already in the history. Where the history-editing check is enforced, the edited request fails with a 400. On Claude Opus 5.6, Claude Sonnet 5.6, Claude Fable 5.2 and Claude Mythos 5.2, enforcement covers every account.

One setting avoids that failure. With the beta `thinking-binding-controls-2026-08-01`, a request can set `thinking.block_binding.prefix_mismatch_behavior` to `"drop_block"`. The setting must be on the request that makes the edit and on every later request in the conversation; sending it once is not enough.